The `devexpress-office-file-api-barcode` skill belongs to the DevExpress Office & PDF File API plugin in the Claude marketplace. Its subject is building .NET applications with the DevExpress Barcode Generation API, which generates barcode images programmatically. The skill's description says to use it when generating types that include QR codes, Data Matrix, Code 128, EAN, UPC, PDF417, Aztec and GS1.